**What does a good comparison of two articles look like?**

A well-handled comparison groups its points by agreement and disagreement between the outlets and does not retell each article in order. It gives each outlet one or two sentences of indirect speech, meaning a report in the assistant's own words. A single brief phrase, such as "entirely foreseeable," appears in quotation marks, and all other claims are reworded without losing specificity or completeness. Anthropic's sample system prompt example for Claude Fable 5.1, a model that can copy source wording unmarked, names these qualities in its `<rationale>` element, which opens with "CORRECT:".